**Worked example: adding a practice area to a legal-clinic profile**

A professor whose clinic uses the legal-clinic plugin from Anthropic's anthropics/claude-for-legal repository wants to start taking housing matters. She runs `/legal-clinic:customize`, the skill that adjusts the clinic's saved profile. The skill's instructions lay out what Claude does next.

First, Claude reads the config. Second, it shows the profile in groups, each with a one-line summary of its present value. Among them is Practice-area templates, which records the active templates (immigration, housing, small business, family and expungement are examples) together with any local overrides. Third, Claude asks:

> What would you like to adjust? Pick a section, or describe the change in your own words.

She answers that she wants housing added. In the fourth step Claude shows the current value, asks for the new one, and explains the downstream effects before confirming. The skill's wording for this case is: "`/client-intake` will route matters of this type through the new template. `/draft`, `/memo`, and `/client-letter` will use the practice-area prompts. `/research-start` will add the corresponding Westlaw search terms."

Suppose the profile has no jurisdiction rules configured. The skill names a practice area switched on without jurisdiction rules as an example of internal inconsistency, and it tells Claude to flag that tension. Claude does not restart the setup interview to resolve it, because the skill calls for one change at a time.

Once the professor confirms, Claude writes the change to the config and closes:

> Done. Your next output will reflect the change. Anything else? You can run `/legal-clinic:customize` anytime.